An outside adviser asks Claude for a profile of a medical device maker as a takeover candidate, but he has not said who the buyer would be. He wonders if the assessment of fit can still be written. Under S&P Global's tear-sheet skill, the Strategic Fit Analysis in the Corporate Development (Corp Dev) format gets written either way. If the user has named the acquirer, Claude is told to tailor the analysis to that acquirer. If not, the instruction is to write it generically but still analytically. In both cases the work is synthesis: combining the relationship data with the business overview to draw connections. The adviser can get a tailored version by stating the acquirer in his request.